**Decision Guide: Does the Insider One Plugin Fit the Job?**

The questions below help a team judge whether the Insider One plugin in the Claude marketplace suits a given need. Insider One is the marketplace plugin for querying the Insider One CDP and APIs in natural language, and its listing calls the underlying connection Insider MCP.

**Does the team want answers without dashboards or hand-written queries?** The listing describes Insider MCP as built for enterprise use. It says teams can explore data, retrieve insights and query platform objects with no need to navigate dashboards or write custom queries. A team that would prefer to ask in plain language matches this purpose.

**Is the question about email campaigns or email analytics?** The plugin lists exactly three tools: `list_email_campaigns`, `get_email_campaign_analytics` and `get_email_overall_analytics`. Each tool name concerns email. A request to see email campaigns or email analytics lines up with these names, while a request about some other area has no matching tool among the three.

**Does the team need to know how requests are carried out?** On this point the listing states that all Insider MCP requests are permission-based and transparent and that they execute through predefined APIs. It claims this ensures security, control and scalability as capabilities expand over time.

As an example, a team that wants to review its email campaigns and their analytics by asking in ordinary words would find both its method and its subject covered by what the Insider One listing describes.